New hires say the onboarding FAQ bot at a furniture maker "takes about ten seconds", and the developer is tempted to type that guess at the top of his report on speeding up its Claude API calls.

The first section of a latency optimization report is "Today's speed", and it has two honest forms. It comes from logs, or it reads "not measured yet". With no logged timings for the bot, the second form is the correct entry.

The gap gets filled when testing starts. A timed run measures the current speed beside each change being tried, on the same tasks and from the same client. That side-by-side figure is the one used for comparison, because latency varies with traffic load and time of day, and an earlier number would not be a fair baseline.